"I don't want to read every guide to find out which three apply to us," a platform engineer at a mid-sized bank tells a colleague. He has been handed the job of bringing Claude Code into the company, and his workaround so far is a spreadsheet in which he marks each document as probably relevant or probably not.

The Claude Code deployment wizard removes that sorting work. It asks a few questions about the organization's environment and, from the answers, produces a Claude Code deployment guide tailored to it. The engineer finds the wizard on Claude Academy's "Set up and govern Claude Code" page, under "Plan your rollout," where it is marked "Start here." He answers the questions about his company's environment and receives the tailored guide to work from.